**Keeping config updates out of the sandbox's reach**

Code running inside the sandbox should neither see config updates nor supply its own config, so the control descriptor is withheld from it. The method differs by platform. A command on macOS or Linux finds `/dev/null` in that descriptor slot, while a command on Windows is given only the three standard streams when it is spawned. The Anthropic Sandbox Runtime (`srt`) does this for the descriptor named by its `--control-fd` option.